A subscriber who hits the plan limit during an interactive Claude Code session might look to the credit balance in the Claude Console to keep working. That balance won't help, since it pays for neither interactive Claude Code nor extra usage beyond plan limits. It is intended for developers creating their own apps and agents on the Claude Platform, which is the scope of the monthly API credits included with Max, Ultra, and Team plans.